Verified domains define whose account-level activities get recorded in the Compliance API Activity Feed. These activities, such as `account_deleted`, belong to a member's account and have a `null` `organization_id`. The member's email address must be on a domain that the parent organization has verified, which rules out domains that cannot be verified, `gmail.com` for example. An organization without a parent organization does not receive account-level activities at all.